**Which number to log when a new Claude model costs more**

Spending climbed the week an application changed models, and the developer wants evidence before tuning anything. Thinking is billed as output, and Claude 5 and later models think by default, so reasoning is a likely source. The remedy on the Claude API is to reduce effort, and the measurement is a before-and-after comparison of how many tokens went to thinking. Responses report that count at `usage.output_tokens_details.thinking_tokens`.